**Cost estimate in the Zoom plugin's co-browsing guide**

The Zoom plugin's customer support co-browsing guide offers a worked estimate for Zoom Cobrowse, the service in which agents view a customer's browser and usage is paid per minute. It assumes 100 sessions per day with an average length of 10 minutes, which comes to 1,000 minutes per day. The guide puts the cost of that volume at roughly $30-50 per day, with the figure depending on the plan.